One set of credentials serves both clients in the Multi-Client Pattern example of the Zoom plugin's rivet-sdk skill. Although the Zoom Rivet app runs a `ChatbotClient` and a `TeamChatClient` on different ports, three identical lines appear in the options object of each constructor:

```javascript
clientId: process.env.RIVET_CLIENT_ID,
clientSecret: process.env.RIVET_CLIENT_SECRET,
webhooksSecretToken: process.env.RIVET_WEBHOOK_SECRET_TOKEN,
```

The option is spelled `webhooksSecretToken`, in the plural, while the variable that supplies it uses the singular, `RIVET_WEBHOOK_SECRET_TOKEN`.